The Zoom plugin's virtual-agent skill opens its Android WebView lifecycle for Zoom Virtual Agent with two setup steps. Step one builds an intent that carries the URL and the policy flags. Step two configures the WebView, where the skill names `JavaScriptEnabled` as a setting and lists multi-window support as optional. Both steps come before any user context config or bridge script is injected.